**Q: My plugin reload got held to protect the prompt cache. Before I ask the user to confirm, can I tell them which MCP servers would come or go?**

Yes. In the TypeScript Agent SDK, when `reloadPlugins({ holdOnCacheImpact: true })` (Agent SDK v0.3.268 or later) returns `held: true`, the response also carries `cache_impact`, which appears in no other case. Its `mcp_servers_added` and `mcp_servers_removed` arrays name the plugin MCP servers that the reload would register or drop, as scoped names of the form `plugin:<plugin>:<server>`.

```typescript
// q is the Query object that query() returned
const result = await q.reloadPlugins({ holdOnCacheImpact: true });
if (result.held) {
  const added = result.cache_impact?.mcp_servers_added;
}
```

Plugin authors write these names, so validate them before showing them to the user.